**Automatic tool loops and automatic caching in Go**

Two kinds of automation reached Go developers together on 2026-02-19, when release 1.26.0 of `anthropic-sdk-go` came out. Automatic caching was exposed as top-level cache control. Running a tool use loop automatically became the job of a new client type in the Anthropic Go SDK called `BetaToolRunner`, which carries the beta prefix in its name.